**Retiring-model warning in non-interactive mode**

Non-interactive mode, which is Claude Code run with the `-p` flag, writes the warning about a retiring or remapped model to stderr when it uses the default text output format. This applies from Claude Code v2.1.182. The structured formats call for a different check: with `--output-format json` or `--output-format stream-json`, read the actual model from the `modelUsage` field of the result message instead.